Halfway through an explanation, Claude Code's answer to Jamal stops short. The first paragraphs are still on screen, followed by a sentence in his company's wording saying the response was blocked. Jamal, a junior developer, assumes the connection dropped and asks the help desk.

His company runs Claude Code on Amazon Bedrock with an Amazon Bedrock Guardrail, the Bedrock feature for content filtering. What he saw is the expected result when the Guardrail blocks a response partway through. The text streamed up to that point stays, and the reply ends with the message configured on the Guardrail for blocked responses.

The closing sentence therefore comes from the Guardrail's configuration, and the help desk can confirm this by comparing it with the blocked-response message set there.